The technical founder of a growing company has not shipped code in a long while, and she is deciding whether AI tools should go to engineers alone or to all staff. She wants to hear from a founder who chose the wider rollout.

Andy Fang, co-founder and CTO of DoorDash, appears on Office Hours with Boris Cherny, a claude.com series hosted by the creator of Claude Code at Anthropic. According to the episode, DoorDash runs Claude Code across its entire company and had recently given every one of its 4,000 employees access to Cowork. Fang talks about delivering customer value faster by raising AI fluency across the company. On his own return to coding he said: "It wasn’t until I was using Claude Code that I was shipping production code again. I had a major comeback."